**Q: Under ZDR I expected nothing at all to be kept from a request. Does that hold when Claude's reply is bound to a schema?**

Not entirely. For structured outputs, the Claude Platform feature that makes Claude's response follow a JSON schema, Zero Data Retention (ZDR) eligibility is "qualified." Your prompts and Claude's outputs are not stored. One thing is cached: the JSON schema itself, for up to 24 hours since its last use. The 24 hours count from the most recent use of the schema rather than from the first request that sent it. A further condition is that restrictions apply to Covered Models.